When the assistant in a Claude chat creates a file through tool use, the bytes of that file can be retrieved over HTTP. The Claude API offers this in its Compliance API, under the endpoint named "Download a Claude-generated file". Given the id of the generated file, the endpoint sends back that file's content in binary form.